"Might not" is the wording Anthropic uses for what happens to marked output after a sampling change, and it signals a chance of loss rather than a guaranteed one. A request to Claude Opus 4.6 with a non-default `top_k`, `top_p`, or `temperature` may therefore return text lacking Anthropic's text watermark. The same uncertainty covers Claude Opus 4.5, Claude Opus 3 (model access on request), Claude Sonnet 4.6, Claude Sonnet 4.5, and Claude Haiku 4.5. Anyone who needs the watermark sends none of the three.